**Measuring variety across a whole eval set**

Sameness is a property of a group of outputs, so it cannot be seen from inside a single comparison. Picture a Claude app that writes product descriptions: each new description wins against the baseline's, and yet all of them now share one style. A case-by-case pairwise judge would report only the wins. Apps exposed to this failure, known as cross-case mode collapse, need a programmatic or set-level diversity metric running alongside the judge.